A developer at a small consultancy opens the fact-checking command of the research agent in Anthropic's anthropics/claude-agent-sdk-demos repository. He wants to know how the sentence a user types ends up inside the prompt, and where the command's short label comes from.

Both answers are at the top of `research-agent/.claude/commands/fact-check.md`. The file begins with YAML frontmatter, a block of settings between two `---` lines, followed by the first line of the prompt:

```markdown
---
description: Fact-check claims or verify information
argument-hint: "<claim or statement to verify>"
---

Fact-check the following claim: $ARGUMENTS
```

The `description` field states what the command does, and `argument-hint` shows what kind of input it expects. The placeholder `$ARGUMENTS` is where the user's claim is inserted, so the text given to `/fact-check` completes the line "Fact-check the following claim: $ARGUMENTS".